Auto mode in Claude Desktop on an LLM gateway depends on the model provider's review once Claude Code's built-in safety check ends on February 16, 2027. The provider's decision on an action is a verdict, and a session that receives verdicts keeps working as it did before. When an action needs a review and none arrives, the action either waits for a user's approval or doesn't run.